Yuki manages a pilot team of twelve inside a large manufacturer on a Claude Enterprise plan. The company's token report covers everyone, and she wants figures for her twelve people only.

The report is built on the legacy `GET /v1/organizations/analytics/usage_report` endpoint with a `read:analytics` API key, and it can filter on request. Yuki lists her team's tagged user IDs in `user_ids[]`. Three other filters narrow results in the same way: `models[]` selects models and defaults to all of them, `products[]` selects product surfaces and defaults to all products, and `slack_channel_ids[]` keeps usage that originated from specific Slack channels. Every array parameter on this endpoint takes at most 100 items, so twelve IDs fit in one request.

To see values per model, she adds `group_by[]=model`. A new integration should be written against `GET /v1/organizations/analytics/usage`.